The Slop Test is a reference file of the outreach-composer skill in Anthropic's Small Business plugin, kept in the knowledge-work-plugins repository on GitHub. Among its rules is one for outreach drafts that genuinely have no hook, meaning no signal, no connection and nothing specific to write about. Its instruction to Claude in that case is "Do not manufacture one." Claude is told to do two things instead: write a shorter message that is honestly cold, and let the business owner know that the message is cold.